**Attestations that are not in effect**

An attestation that is not in effect has no influence on a control's result in the Claude Compliance API security posture response: `status` and `rating` are what they would be with no attestation. The `attestation` object still appears if it is of a kind that the response shows, and its `state` is then something other than `in_force` or `null`. A kind that the response leaves out stays `null`. On an automatic control, an attestation is out of effect for as long as the check reads a value different from the one it was saved on.